**Our pipeline sets `tool_choice` to `any` on several Opus versions. What overhead should I budget for each, and where's the number for Opus 5.6?**

With `tool_choice` set to `any` or `tool`, the system prompt that the Claude API adds to enable tool use is 406 tokens on Claude Opus 5, 410 on Claude Opus 4.8, 804 on Claude Opus 4.7, 589 on Claude Opus 4.6 and 588 on Claude Opus 4.5. Each figure assumes at least one tool in the request and excludes tool definitions, `tool_use` blocks and `tool_result` blocks.

You haven't missed the Opus 5.6 number: no `any`/`tool` count is listed for Claude Opus 5.6 or Claude Opus 5.5. Those two have only an `auto`/`none` count, 285 and 286 tokens respectively.